A failed attempt to access a Claude artifact shows up in the Compliance API feed (GET `/v1/compliance/activities`) as `claude_artifact_access_failed`, and the creation of an artifact shows up as `claude_artifact_created`. Copying has a type of its own. Someone who can view an artifact may duplicate it into a new one under their own ownership, leaving the original unchanged, and that person is the actor on the resulting `claude_artifact_duplicated` activity.